### Where is `updated_at.lt` on the remote session list?

**Q:** The Compliance API's local session list takes `created_at.gte` and `created_at.lt`, so I figured remote sessions take an `updated_at` pair the same way. What's the syntax?

**A:** There is no such pair. `GET /v1/compliance/apps/sessions/remote` in Claude's Compliance API offers no upper bound on update time: neither `updated_at.lt` nor `updated_at.lte` is available. You get lower bounds only, `updated_at.gte` and `updated_at.gt`, and they work only together with `order_by=updated_at`. An `updated_at` filter sent without that ordering fails with a 400 `invalid_request_error`:

```text
updated_at filters require order_by=updated_at, which takes updated_at.gte and updated_at.gt.
```

When you add the ordering, keep the first-page bound within the last 30 days.